**Q: We sometimes have Slack guests in our channels. Is there a Claude Tag setting for how Claude acts while they're around, and can I see it in Terraform?**

There is, and it is called `guest_policy`. It controls what Claude does in a channel while a Slack guest is in it. The Anthropic Terraform provider's `anthropic_beta_claude_tag_slack_channels` data source returns it as a read-only attribute under `items.settings`, and its schema has three options: `allow`, `channel_only` and `restrict`. Each appears as a nested attribute of `guest_policy`, not as a plain string.

The nearest settings level that sets `guest_policy` decides. Use `include_inherited = true` to see the policy that applies in each channel instead of only what the channel stores.